**One hard turn in a long, cached session**

A database migration assistant holds lengthy sessions on top of a cached prompt containing the customer's schema. Most turns are small column renames, but then comes "Plan the cutover without downtime." The developer considers rewriting the system prompt mid-session, yet wants the cached prompt left alone.

Adaptive thinking on the Claude API, where Claude decides per request whether and how long to think, offers two better options. Per-message effort is meant for a cached conversation whose right thinking depth changes partway through; effort is the setting for how readily and deeply Claude thinks.

The other option steers a single turn through wording. The app ends the cutover message with `Please think hard before responding.` For a trivial rename, it can end the message with `Answer directly without deliberating.` In both cases the cached prompt is unchanged.